How much can a contract-comparison product spend on the Claude API in one month before it is stopped? The finance lead needs the figure for a three-year model in which usage grows from a few hundred dollars to six figures.

The answer depends on the organization's usage tier. The monthly spend cap is the maximum an organization can spend on the API each calendar month:

| Usage tier | Monthly spend cap |
| --- | --- |
| Start | $500 USD |
| Build | $1,000 USD |
| Scale | $200,000 USD |

A month projected at $700 exceeds Start but fits Build, and one projected at $30,000 fits only Scale among these three. Organizations on the Custom tier have no monthly spend cap, and their limits are arranged with their account team.